Commands written by an agent should run exactly as written, without the shell expanding `!` from history or letting completion consume tab characters. On a self-hosted Claude Managed Agents server, your own sandbox image achieves this with four Dockerfile lines, which also disable the history file and locate the terminal description:

```dockerfile
ENV histchars=
RUN printf '\nset disable-completion on\n' >> /etc/inputrc
ENV INPUTRC=/etc/inputrc TERMINFO=/etc/terminfo HISTFILE=/dev/null
RUN test -r /etc/terminfo/d/dumb
```

Placement matters: the lines belong before any `USER` instruction. The directory `/etc/terminfo` fits Alpine with `bash`, and other base images need their own path. Together the lines define `histchars`, `INPUTRC`, `TERMINFO`, and `HISTFILE`.